**Questions from a new learner of AI Fluency for Scientists**

*I run experiments at the bench and have never used AI. Can I follow it?*
Yes. This beta course on Claude Academy requires no AI experience, and it addresses bench, computational and clinical scientists working in the life sciences.

*Is it mostly reading?*
Most lessons are hands-on exercises in Claude, and each takes between 2 and 7 minutes.

*Where does it start, and where does it go?*
It opens with "Lay the groundwork", where you plan how to collaborate with an AI and which data you are comfortable sharing. Five more sections follow: "Give AI the context and goals it needs", "Build good habits for working with AI", "Learn to work agentically", "Find the edge of Claude's evolving capabilities" and "Set benchmarks for the progress that matters to you".

*What are the "sharing rules" that I make early on?*
They are your own list of what may go to an AI tool. You tell Claude your role and research area, and ask it to list the kinds of material that you probably handle, with a suggestion for each: share, change first, ask first or don't share. You correct the list and download it as a file named "sharing rules".

*Can I accept Claude's suggestions unchanged?*
Review them, because Claude doesn't know your institution's policy. Wherever you are unsure, write "ask first".

*Do I need the file after that lesson?*
You do. A later part of the course has you give it to Claude, so save it somewhere easy to find.